A small script at a veterinary scheduling company downloads every entry in the organization's Compliance API Activity Feed, then throws away everything except the entries about Anthropic employees viewing content. It works, but it fetches far more than it keeps.

The feed can do that filtering. With Access Transparency enabled (it is available to eligible customers), each human view of covered content by Anthropic personnel is delivered as an activity of type `anthropic_access`. The `activity_types[]` query parameter selects that type:

```bash
curl --fail-with-body -sS -G \
  "https://api.anthropic.com/v1/compliance/activities" \
  --data-urlencode "activity_types[]=anthropic_access" \
  --data-urlencode "limit=50" \
  -H "x-api-key: $ANTHROPIC_COMPLIANCE_ACCESS_KEY" \
  -H "anthropic-version: 2026-10-21"
```

This curl request sends a Compliance Access Key in the `x-api-key` header and sets `limit` to 50. The Compliance API must be on, or the events can't be read.